`ZoomVideoSDKErrors` is the result-code enum of the Zoom Video SDK for Windows. Its general codes, each prefixed `ZoomVideoSDKErrors_`, run from 0 to 10 without gaps and then jump to 100. Zero is `Success`, and 100 is `Unknown`. The Windows API reference in the partner-built Zoom plugin (anthropics/knowledge-work-plugins) opens the enum with these twelve entries, before the authentication and session groups.

```cpp
ZoomVideoSDKErrors_Success = 0,
ZoomVideoSDKErrors_Wrong_Usage = 1,
ZoomVideoSDKErrors_Internal_Error = 2,
ZoomVideoSDKErrors_Uninitialize = 3,
ZoomVideoSDKErrors_Memory_Error = 4,
ZoomVideoSDKErrors_Load_Module_Error = 5,
ZoomVideoSDKErrors_UnLoad_Module_Error = 6,
ZoomVideoSDKErrors_Invalid_Parameter = 7,
ZoomVideoSDKErrors_Call_Too_Frequently = 8,
ZoomVideoSDKErrors_No_Impl = 9,
ZoomVideoSDKErrors_Dont_Support_Feature = 10,
ZoomVideoSDKErrors_Unknown = 100,
```